**I've got a pile of messages on eno.vn and a couple of people haggling with me. Can Claude Code help me catch up and respond, or is it only for searching?**

It can help with both the messages and the haggling. The Eno.vn plugin for Claude Code includes a skill called `chat-and-offers`, which reads and answers a person's conversations with buyers and sellers on eno.vn, a marketplace in Vietnam. The same skill can make an offer, counter one or decline one, with amounts in VND. It is meant for requests like yours, such as asking what is waiting in your chats or wanting a reply sent.